List results in the Anthropic Python and TypeScript SDKs act as auto-paginating iterators for Claude Managed Agents (beta). Iterating the result of a list call directly follows the `next_page` cursor from page to page, so no cursor handling is needed. The traversal is forward-only. In Python, this loop visits agents on every page:

```python
for agent in client.beta.agents.list():
    print(agent)
```